**How to read a custom tool from a Bedrock agent in Terraform**

These steps use `anthropic_beta_bedrock_agent`, a data source in the Anthropic Terraform provider (public beta) that represents a Managed Agents agent on Amazon Bedrock.

1. Retrieve the agent. The only required argument is `agent_id`, the unique identifier of the agent. The result includes `tools`, the list of tool configurations available to that agent.

2. Find the custom tool under the nested schema `tools.custom`. Four read-only attributes describe it: `name` (String), `description` (String), `input_schema` (String) and `permission_policy`.

3. Read `input_schema` to learn what input the tool takes. It contains the JSON Schema for the custom tool's input parameters. Its type is String, so the schema arrives as one string value and not as nested Terraform attributes.

4. Check whether `permission_policy` is present. On a custom tool it can be absent when none was set, and that absence means `always_allow`. An audit that looks only at policies that are present would miss those tools.

5. If a policy is present, inspect its nested attributes. There are three, all read-only: `always_allow`, `always_ask` and `auto`. These are the same three that appear in the policies under `tools.agent_toolset_20260401.default_config`, `tools.mcp_toolset.configs` and `tools.mcp_toolset.default_config`.

Every attribute in steps 2 to 5 is read-only, so the data source reports these values and a configuration does not set them there.